Consider a hillclimb eval on Claude Platform with 200 rows, each graded on two criteria. The state file, `state.json`, has to describe both the rows and the criteria. All 200 rows, rather than a sample, belong in one required array whose type is `Example[]`. The two criteria belong in another required array of type `Metric[]`. In the v2 schema the first is called `examples` and the second is called `metrics`.